A freelance translator added file access to Claude Desktop on her Windows laptop, and the Filesystem Server never connected. She found the log folder but isn't sure which file to open first.

For a question about the connection itself, the file to read is `mcp.log`. Claude Desktop uses it for general logging about Model Context Protocol (MCP) connections and about connections that fail. MCP is the protocol through which local servers such as the Filesystem Server supply tools to Claude.

On her machine, `mcp.log` sits in `%APPDATA%\Claude\logs`. The same file lives in `~/Library/Logs/Claude` on macOS and in `~/.config/Claude/logs` on Linux. It differs from the neighboring `mcp-server-SERVERNAME.log` files, which capture one named server's stderr output. Since her problem is a failed connection, she opens `mcp.log` and looks there for the failure.